**Field list for PDF sources, please**

*Writing a small wrapper around the Claude Messages API. Which keys go in `source` for inline data versus an uploaded file?*

Both shapes sit inside a `document` content block. Inline base64 takes three keys, and a Files API reference takes two:

```python
# Base64: type, media_type, data
{"type": "base64", "media_type": "application/pdf", "data": pdf_data}

# Files API: type, file_id
{"type": "file", "file_id": file_upload.id}
```

Here `pdf_data` is the encoded string and `file_upload` is the object returned by the upload. Your wrapper should account for platform differences. Amazon Bedrock and Google-managed Claude Models on Google Cloud accept base64 sources only, and on Microsoft Foundry a `file_id` source needs a Hosted on Anthropic deployment.